One sandbox per session takes two pieces in self-hosted Claude Managed Agents (beta). Inside the sandbox, the entrypoint must serve one claimed session and exit, which is what `ant beta:worker run` does. Outside it, the polling process must hand off each work item, because by default `ant beta:worker poll` executes sessions and their tools in its own process. The `ant` CLI flag that makes the poller call your script for each claimed item is `--on-work`.